"What do I put in the version field?" asks a contractor finishing a log converter for a bicycle rental network. She has left it blank, because the incoming Anthropic records contain nothing that looks like a schema version.

No input field supplies it. The mapping from Compliance API Security posture activities to the Open Cybersecurity Schema Framework (OCSF), an open schema for security events, is written for OCSF 1.6.0. Every mapped event carries that number as a constant in `metadata.version`:

```json
{ "metadata": { "version": "1.6.0" } }
```

If the rental network validates events against a different OCSF version, she needs to check each mapped attribute against that version. Two differences show why: OCSF 1.7.0 makes `metadata.uid` the identifier of the OCSF event itself, and OCSF 1.9.0 deprecates `actor.app_name` in favor of `actor.application`.